Upgrading a marathon-training coach from Claude Sonnet 5.5 to Claude Sonnet 5.6 looks routine until someone checks the deployment map. The coach condenses past weeks of conversation and keeps recent turns along with their reasoning, and one region runs on Amazon Bedrock.

This setup uses compaction and preserved thinking, a Messages API beta enabled by the `compact-2026-09-04` header, under which thinking blocks survive in turns kept after a summary that the API wrote. Claude Sonnet 5.6 is supported for it on every listed platform but one. It appears on the Claude API, Claude Models on Google Cloud (Google managed), Microsoft Foundry hosted on Anthropic, Microsoft Foundry hosted on Azure and Claude Platform on AWS. Amazon Bedrock is the exception. The Bedrock region can stay on Claude Sonnet 5.5, which is listed there, while the other deployments move ahead.